Claude reads recipe cards from an uploaded photo or file. It deciphers the handwriting, interprets abbreviations and works out how the recipe is structured, and it can do this even with cards that are faded or damaged. The request can go further than transcription: a prompt such as "Decode the handwriting, convert vague measurements into precise amounts, and write clear steps" asks Claude to produce a version with exact quantities and instructions that are easy to follow.